**Q: Where should logs from a new MCP server go? Through the protocol's logging feature?**

Avoid that for new work. Protocol logging, a server feature of the Model Context Protocol (MCP), is deprecated as of protocol version `2026-07-28`. New implementations have two alternatives: log to `stderr` for stdio servers, or use OpenTelemetry.

The `stderr` option applies to servers on the stdio transport, the one that uses standard input/output streams for direct communication between local processes on the same machine. OpenTelemetry is the other alternative named for logging. Protocol logging shares its deprecated status in `2026-07-28` with two client features, roots and sampling.